An engineer at a medical device startup is asked to gather "the regulatory identifiers" for a trial protocol and isn't sure which numbers apply. Subsection 6.1 of the protocol, as laid out by Step 3 of the clinical-trial-protocol skill in the anthropics/healthcare repository, gives the list. Every device entry states the device name (commercial or investigational), the manufacturer's name and location, and the FDA classification, Class I, II or III, with product code. The regulatory status then depends on the pathway:

- If 510(k) cleared: K-number and clearance date
- If De Novo: DEN-number and classification date
- If PMA approved: P-number and approval date
- If investigational: "Investigational device, IDE application [submitted/pending/approved], IDE number [if applicable]"

If the startup's device is still investigational, the engineer collects the IDE application status and the IDE number where one applies.